**I've been treating the Usage page as our list of channels Claude Tag is in. Is there a proper roster? Also, some usage shows $0.00.**

The roster is the Channels tab under Claude's access. Every Slack channel that Claude Tag (Claude working in your team's Slack) has been added to shows up there automatically, whether or not it has spent anything.

The Usage page has a different job: it holds spend by channel and the per-channel limits. It reports promotional-credit usage as $0.00, which may explain what you're seeing. For that usage, open the Analytics page, which shows spend by channel in read-only form and includes the promotional-credit portion.